A moving company's quote assistant has a summary of a long chat in hand. Its developer was about to add a dummy "continue" message to get things going again.

No dummy turn is needed. After threshold compaction (beta) pauses a message thread, an append-only Claude Messages API conversation, a create request can start the new thread from the summary alone:

```json
{
  "model": "claude-opus-5-6",
  "max_tokens": 16000,
  "cache_control": {"type": "ephemeral"},
  "system": "You prepare moving quotes.",
  "thread": {"type": "create"},
  "context_management": {
    "edits": [{"type": "compact_20260112", "pause_after_compaction": true}]
  },
  "messages": [{
    "role": "assistant",
    "content": [{
      "type": "compaction",
      "content": "Summary of the conversation: the user is moving a two-bedroom flat and asked about piano transport."
    }]
  }]
}
```

Include the thread's `tools` if it has any, and send the same beta headers, `message-threads-2026-08-12` and `compact-2026-01-12`. Do this only when the block's `content` is not `null`. It works on the Claude API, Claude Platform on AWS, and Claude in Microsoft Foundry.